**If I ask Claude Tag for something, is it acting as me or as itself? I'm never sure what it can reach.**

That depends on where you ask. In Slack channels and group DMs, Claude Tag uses its own service accounts. In a one-to-one direct message, it uses your own claude.ai account. If you haven't connected a Claude account, a one-to-one DM runs on Claude Tag's own accounts, but only for a limited time.

There's also a middle case. In a channel or group DM, your own connectors can serve your own request once you allow it. Work done that way is recorded under your name rather than Claude Tag's.